A streaming request to Haiku 4.5 on Amazon Bedrock that fails with a 400 deserves a look at its tool definitions. Older Bedrock deployments of Haiku 4.5, Sonnet 4.0 / 4.5 and Opus 4.5 / 4.6 have rejected the field that turns off buffering of tool input, although Bedrock is among the platforms where that field is available. The fix is to drop this entry from the tools wherever the 400 occurs:

```json
"eager_input_streaming": true
```